**Q: Nothing broke in our tests, so can we assume our sandbox code is exempt from the new Claude API restrictions?**

A passing test doesn't show that. Claude Managed Agents (beta header `managed-agents-2026-04-01`) phases in the errors for `limited` cloud sandboxes. Until December 14, 2026, the only ones in force are those marked "already fails": memory store writes through the API, creating or updating an `mcp_oauth` vault credential with a `refresh` block, and validating an `mcp_oauth` credential. The remaining errors reach sandboxes in stages from that date, so a call can succeed now and be rejected later. Compare your code against the restricted calls and move every match out of the sandbox, including the ones that still return success.